**Returning a link to a screenshot fails**

Imagine a worker that stores a screenshot somewhere and then points to its address as the image source in the tool result. A self-hosted Claude Managed Agents server answers that result with status `400`, and a document referenced the same way gets the same response. The cause is the `url` source, which your server doesn't accept in tool results that come from workers.